`anthropics/anthropic` is the Terraform provider that lets you describe Claude Tag as configuration. It has resources for a Slack channel, a Slack workspace and a Bundle target, along with data sources for reading them. Its Claude Tag support runs on the Claude Tag API, which is in beta and available to Claude Enterprise organizations only. An organization of any other kind can't manage Claude Tag through this provider.